Two player-stats lookups come back from Claude in one reply of a fantasy-football bot built on the Messages API with `claude-opus-5-6`. The developer has both answers and wonders how to write them into the history so that Claude keeps asking for several things at once.

Requesting several tools in one turn is parallel tool use. Each request is a `tool_use` block, and each answer is a `tool_result` block. The assistant turn holding the requests should be followed by exactly one user message carrying all the answers. In schematic form:

```json
// Correct
[
  {"role": "assistant", "content": [tool_use_1, tool_use_2]},
  {"role": "user", "content": [tool_result_1, tool_result_2]}
]

// Wrong
[
  {"role": "assistant", "content": [tool_use_1, tool_use_2]},
  {"role": "user", "content": [tool_result_1]},
  {"role": "user", "content": [tool_result_2]}
]
```

The first layout maintains parallel tool use, while one message per result reduces it. With async tools, this grouping covers each call's first `tool_result` block.